Mei runs a release-notes product. Each customer connects personal GitHub, Linear and Slack accounts, and the agent must act with that customer's tokens and nobody else's.

Claude Managed Agents handles this with vaults. A vault is a per-user container of credentials: it is registered once, then referenced by ID on every session created for that user, which keeps one person's tokens isolated from everyone else's. In the Python SDK, given an existing `env` and `agent`:

```python
from anthropic import Anthropic

client = Anthropic()

# Once per user
vault = client.beta.vaults.create(
    display_name="Customer 001",
    metadata={"internal_user_id": "u_001"},
)

# On every session for that user
session = client.beta.sessions.create(
    environment_id=env.id,
    agent={"type": "agent", "id": agent.id, "version": agent.version},
    vault_ids=[vault.id],
    title="Release notes",
)
```

Between those two steps, Mei adds the customer's credentials to the vault with `client.beta.vaults.credentials.create`. A second customer gets a second vault, and that customer's sessions carry its ID.